**Design note: expressing "no advisor" in a config sync tool for Claude Managed Agents**

Our sync tool reads agent definitions from a repository and sends updates to Claude Managed Agents (beta). Engineers expect that deleting the advisor line from a definition removes the advisor, the model an agent's primary thread consults mid-turn. A naive sync fails that expectation without any error. On an agent of type `multiagent_20261001`, an update that says nothing about `advisor` preserves the current one. Consultations would stay possible, each billed at the advisor model's rates and counted in both the advisor thread's usage and the session's totals.

The tool must therefore turn a deleted line into the right payload, and the payload depends on the live agent's current multiagent type.

| Live type | Live state | Update to send |
|---|---|---|
| `multiagent_20261001` | advisor enabled | `multiagent: {"type": "multiagent_20261001", "advisor": {"type": "disabled"}}` |
| `coordinator` | `agents` holds the advisor and others | the `multiagent` block again, type `coordinator`, with the advisor entry left out of `agents` |
| `coordinator` | `agents` holds the advisor alone | `"multiagent": null` |

**Guard.** The tool refuses to send the first row's payload to a `coordinator` agent. There it counts as a change of type and overwrites the entire block. The `agents` list is lost, and `subagents` and `workflows` fall back to their defaults, which are on. A one-line cleanup would then change who the agent can delegate to.

**Rejected alternative.** Always sending `"advisor": {"type": "disabled"}` under the newer type would be simpler, but it would convert every `coordinator` agent by accident. Moving an agent to `multiagent_20261001` stays a separate, deliberate operation.